**Directory arguments to `ant apply`**

`ant apply`, the Anthropic CLI command that syncs Managed Agents resource files to the Claude API, accepts `.` or a directory as an argument. It walks that directory to any depth and applies everything that looks like a resource. Four things qualify:

- a file with a top-level `type:`
- a file directly in `agents/`, `environments/`, `memory_stores/`, `vaults/` or `deployments/`
- a file whose name is or starts with `agent`, `environment`, `memory_store` or `deployment`
- a directory holding a `SKILL.md`